Halfway through a conversation with Claude about reorganizing lesson plans, a high school history teacher realizes he wants the documents actually edited, not a list of instructions. Does he need to switch to a different tool?

In the unified Claude experience, he does not. Every conversation starts as a chat. When a task calls for it, Claude uses the capabilities of Claude Cowork, its mode for carrying out work in files, with permission to read, edit, and create the files he chooses. That lets Claude complete the task rather than just describe how to do it.

The unified experience is rolling out across plans. Until it reaches his account or organization, he will find Cowork next to Chat and can start the job there.